**Part one of five, then a question**

A radio station's developer gives Claude Sonnet 5.5, at `low` effort, a five-part update to the playlist scheduler. The agent finishes one part and asks whether to continue. At `low` and `medium`, it may also pause to confirm plans or ask things it could answer itself. Higher effort is the first remedy. To keep the level, add this to the system prompt:

```text
Keep working until everything the user asked for is done, and only stop to ask when you can't go on without the user or before a risky step.

When the work the user asked for is done and checked, stop and report. Don't add features, tests, files, docs, or refactors that weren't asked for. If you think one would help, mention it at the end instead of doing it.
```

Sessions at those levels then run longer and cost more. The prompt doesn't replace the developer's own rules on risky or irreversible actions, which stay in the system prompt.